**Q: We're midway through the vote on our MCP SEP and someone raised a good point. If I rework the design now, do the yes votes so far still stand?**

A: They don't if the change is material. Votes on a Model Context Protocol Specification Enhancement Proposal (SEP) are tied to a specific revision: the voting record lists both the eligible voters and the revision being voted on. When a proposal changes materially during the seven-calendar-day vote, it goes back to review, and votes cast for the earlier revision do not carry over.

Check the calendar before reworking it, because a vote that cannot conclude before the review window closes is deferred to the next window.